Following an old blog post, the developer of a campsite reservation bot is hunting for the place in C# to attach `files-api-2025-04-14` before sending a park map PDF to Claude.

That step is obsolete. The Claude Files API is out of beta and needs no beta header. Code calls `client.Files` directly, on one condition: the project must use version 12.41.0 or later of the Anthropic C# SDK.

```csharp
AnthropicClient client = new();

FileMetadata meta = await client.Files.Upload(new FileUploadParams
{
    File = new BinaryContent
    {
        Stream = File.OpenRead("doc.pdf"),
        FileName = "doc.pdf",
        ContentType = new("application/pdf"),
    },
});
```

The developer checks the installed SDK version first and upgrades if it is below 12.41.0. Any older code in the bot that still sends `files-api-2025-04-14` should be moved off it.